A gap in cost or time-to-first-token between two eval configurations is partly produced by run order or cache setup when one of them had a warm prompt cache and the other ran cold. To expose this, whenever caching helps any of the compared configurations (called arms), cache-read tokens should be logged for each trial and a cache-hit rate reported for each arm. Claude is instructed to flag comparisons whose hit rates are materially different. The instruction belongs to the metrics hygiene checks in `audit.md` of the eval-audit-and-sweep skill, from Anthropic's "Picking the Right Model" workshop.